After a reorganization, an in-house lawyer in Dublin inherits a stack of British vendor files. She wonders whether the United Kingdom still follows the EU's data protection regulation or has its own version now.

The compliance-check skill in Anthropic's legal plugin addresses this in its table of regulations to monitor. It lists UK GDPR as a separate entry with the United Kingdom as its jurisdiction, and describes it as the post-Brexit UK version of GDPR. According to the skill, the ICO oversees it, and it is similar to EU GDPR but has UK-specific adequacy.

For her files, that means treating the UK regime as close to the EU one but distinct, with its own regulator. The skill assists with legal workflows without providing legal advice, and it asks users to verify current requirements with authoritative sources.